Getting HTML back from a Glean API call where JSON was expected is a sign of a wrong host, whatever the status code. Per the Glean API reference in Anthropic's enterprise-search skill (claude-tag-plugins repository), the cause is almost always that requests are aimed at the web UI host when they should reach the API/backend host. The setting to check is `GLEAN_BASE_URL`, the base address to which `/rest/api/v1/...` paths are appended.